A platform lead, Dmitri, has a backlog of agent ideas and wants to know which of them would gain from having Claude handle tool calls and results in code instead of reading every response.

Programmatic Tool Calling (PTC) in the Claude API does that work in the code execution environment. The Claude Cookbook tutorial of November 24, 2025 suggested adapting its pattern to these use cases:

- Financial data analysis and reporting with sequential lookups
- Multi-entity health checks that depend on initial scan results
- Large file processing with metadata (CSV, JSON, XML parsing)
- Database query result aggregation with follow-up queries
- Batch API operations with conditional logic based on initial results

Dmitri can match his backlog against this list, then check that the tools for each candidate are safe for repeated execution without human oversight.